# Flash cards: Claude Mythos 5.2 for teams leaving Claude Mythos 5

Claude Mythos 5.2 (`claude-mythos-5-2`) is open only to organizations verified through Anthropic's verification programs. These cards cover Messages API code.

**Card 1. A response holds an empty `thinking` block. Can the next request omit it?**
No. Every `thinking` block returns to the API unchanged on each turn, empty or not.

**Card 2. A stored conversation is replayed through an unrelated account. What happens?**
The API drops the Claude Mythos 5.2 thinking blocks, because another account produced them. Replay through the producing account or one linked to it.

**Card 3. What replaces `tool_choice` of `any` or `tool`?**
Use `auto` together with an explicit instruction and `strict: true` tools, or switch to JSON outputs.

**Card 4. Does that answer hold with customer-managed encryption keys?**
Only in part. Claude Mythos 5.2 offers no strict tool use or JSON outputs in such organizations. The code keeps `auto` and the instruction and checks the tool input itself.

**Card 5. Which advisors suit a Claude Mythos 5.2 executor?**
With the advisor tool (beta), where the executor model is paired with an advisor model, the advisor's `model` is `claude-fable-5-2` or `claude-mythos-5-2`.

**Card 6. What is read first when `stop_reason` is `"refusal"`?**
Read `stop_details.category` ahead of the response content.

**Card 7. Does fast mode need `fast-mode-2026-02-01`?**
Messages API requests to Claude Mythos 5.2 use fast mode without that beta header. On the Claude API the price equals Claude Fable 5.2 fast mode: $16 USD input and $80 USD output per million tokens.

**Card 8. Do Claude Mythos 5 measurements carry over?**
Repeat the sweep across effort levels, set fresh cost and latency baselines, and review inherited system prompts, skills and other instructions.